Claude Models on Google Cloud (Anthropic managed) is the Claude API run by Anthropic and reached through a Google Cloud project, and it includes several administration features. Workspaces can be managed both in the Claude Console and through the Admin API. User profiles are available for end-customer attribution. The Rate Limits API is supported for reading limits. Spend limits can be set at the organization level and at the workspace level in the Claude Console.